**Q: Long agent run, forty expired reminders in my transcript, all sent with `clear_at`. Am I paying for those? Tempted to filter them out.**

You aren't paying input tokens for them, and filtering would hurt. A turn-scoped system message (`"clear_at": "next_user_message"`, beta `mid-conversation-system-clear-at-2026-08-21` on the Claude API) renders nothing once it has been cleared and costs no input tokens.

It does remain part of the record used by preserved thinking. On models with that check, such as Claude Fable 5.2 and Claude Haiku 5.5, each `thinking` block's `signature` covers the system prompt, the tools and every message before the block, cleared ones included. Removing or altering one loses the reasoning after that point or fails the request. Replay all forty copies byte for byte, in their original positions.